**Review Comments on a Plan to Roll Out Databricks Connectors in Claude**

*Draft plan from a private equity team:* "The organization owner adds one connector named 'Databricks', and analysts then ask Claude which portfolio companies are ready for exit."

**Comment 1: One connector is not enough.** For the exit question, Claude might first use Genie, which turns plain English into SQL, to find companies held more than 3 years along with their latest financials. It might then call the firm's own Unity Catalog functions, here `calculate_normalized_ebitda()` and `compute_portfolio_irr()`, and finally use Genie again to query market comparables for valuation ranges. Genie and Unity Catalog functions come from different Databricks servers, and each server is added to Claude separately.

**Comment 2: Spell out the owner's steps.** The Claude organization owner opens Organization settings > Connectors, clicks "Add" or "Add connector", and picks the custom option, choosing "Web" if "Web" and "Desktop" are offered. The owner then enters the Databricks workspace's integration URL, names the integration, and follows any prompts that remain.

**Comment 3: Change the name.** With several Databricks connectors in the list, a bare "Databricks" does not say which server it is. Unique names such as "Databricks Genie Agent", "Databricks UC" and "Databricks Search" identify each one.

**Comment 4: Add a step for analysts.** The plan ends with the owner, yet each analyst still has to connect every Databricks connector from their own connectors after the owner has added them.